`print-credentials` and `status` are the two `ant auth` subcommands that help when an `ant auth login` session is reused from `curl` or another HTTP client calling the Claude API. The first, with `--access-token`, prints the active profile's access token, refreshed beforehand if expired or near expiry. The second shows the logged-in organization and workspace and warns when an environment variable overrides the login.

```bash
ant auth print-credentials --access-token
ant auth status
```